**Auto mode and deny rules**

Auto mode is a Claude Code permission mode in which a classifier model reviews actions before they run and blocks the ones it rejects. It doesn't loosen deny rules: a call blocked by a deny rule stays blocked in every permission mode, auto included. Operators of self-hosted environments, in public beta on Team and Enterprise plans, can start sessions in this mode with `--permission-mode auto`, but only where default-deny network egress and the rest of the deployment hardening are in place.